The support supervisor at an online clothing store has a cluttered WhatsApp contact list. A wholesale buyer should be kept handy, finished cases should be put away, a spammer keeps writing, refund requests need a tag, and one difficult case belongs with a particular teammate. The store manages WhatsApp Business with LetsBot, and the LetsBot connector for Claude supplies five tools for organizing contacts. `pin_contact` pins a contact, which fits the wholesale buyer. `archive_contact` archives one, which fits the finished cases, and `block_contact` deals with the spammer. For sorting and handing off, `assign_label` applies a label, such as one for refunds, and `assign_moderator` assigns a moderator. The supervisor's five chores line up with these five tools in the same order.